**Getting tokens for streaming, archiving or recording a Zoom webinar**

Which token endpoint to call in the Zoom Meetings API depends on the job. Local recording of a webinar has its join token at `GET /webinars/{webinarId}/jointoken/local_recording`, and live streaming has one at the sibling path ending in `live_streaming`. Local archiving gets an archive token from the path ending in `local_archiving`. Apart from these three, the webinar's own token comes from `GET /webinars/{webinarId}/token`, the operation named `webinarToken`. The partner-built Zoom plugin in Anthropic's knowledge-work-plugins repository documents these paths in its Meetings reference.